The Claude Mythos models with published prices, namely Mythos 5.2, Mythos 5.1 and Mythos 5, are not open to every Claude Platform customer. Their availability is limited to organizations verified through Anthropic's verification programs, of which the Cyber Verification Program is one example. To request access, an organization applies to whichever program covers its use case. The model prices of Claude Mythos 5.2 match those of Claude Fable 5.2, at $8 input and $40 output per million tokens.